ZDR, short for zero data retention, covers Claude's structured outputs with qualified eligibility, and restrictions apply to Covered Models. Under these terms neither prompts nor Claude's outputs are stored. The one thing cached is the JSON schema, which is kept for up to 24 hours since its last use. Strict tool use, enabled by `strict: true` on tools, shares these terms because it relies on the same grammar pipeline.